**Q: Got `Sandbox settings can't be changed here` in Claude Code. How do I tell what's blocking it?**

Run `/status` and read the **Setting sources** line. The `/sandbox` command, which changes Bash sandboxing settings, gives this error when `sandbox.enabled`, `sandbox.autoAllowBashIfSandboxed`, or `sandbox.allowUnsandboxedCommands` is set either in managed settings or with the `--settings` flag. The **Setting sources** line shows which one to fix.

If it lists `Command line arguments`, take those keys out of the `--settings` flag and restart Claude Code. If it lists `Enterprise managed settings`, an admin needs to change the keys.